Speed and low price go together among current Claude models. The Fastest rating and the lowest rates, from $0.10 input and $0.50 output per million tokens, belong to Claude Haiku 5.5. A Fast rating at $2 and $10 describes Claude Sonnet 5.6. Two models are rated Moderate: Claude Opus 5.6 at $4 and $20, and Claude Fable 5.2 at $8 and $40. How long a given request takes still depends on thinking effort and on how long the prompt and output are.